# Design note: choosing building blocks for Claude Code automation

**Context.** Our platform group has four automation requests that involve Claude Code, Anthropic's agentic coding tool. This note records which feature we assigned to each one.

**Request A: overnight analysis of CI failures.** The work repeats, so it belongs on a schedule. Claude Code's best options for recurring runs are Cloud scheduled tasks and Desktop scheduled tasks. Our laptops are off at night. Cloud scheduled tasks (formerly routines) run in the cloud and keep going when a computer is off, while Desktop scheduled tasks run on a person's own machine. Decision: Cloud scheduled tasks.

**Request B: PR review and issue triage in the pipeline.** Claude Code has two integrations for this, GitHub Actions and GitLab CI/CD. Our pipelines run on GitLab. Decision: GitLab CI/CD.

**Request C: a large task that needs many subagents working at once.** Orchestrating many subagents simultaneously is what dynamic workflows in Claude Code are used for. The Claude Code team describes its own use of them in the blog post "A harness for every task" (https://claude.com/blog/a-harness-for-every-task-dynamic-workflows-in-claude-code). Decision: dynamic workflows, with the post assigned as reading.

**Request D: an agent for our in-house release process.** This workflow is specific to us. The Agent SDK is the best option for building custom agents for one's own workflows. Agents built with it are powered by Claude Code's tools and capabilities, and we keep full control over orchestration, tool access, and permissions. Decision: Agent SDK.